**Which agent version did a run use?**

Deployments in Managed Agents, a beta feature of the Claude API, pin an agent together with a version, so every run can be traced to an exact agent ID and version number. The record returned by `GET /v1/deployment_runs` captures that pair as it stood when the run fired and never leaves it unresolved. The values sit in the run's `agent` object: `agent.id` gives the identifier, `agent.version` gives the number, and `agent.type` is `"agent"`.